Deciding who sees a streaming TV ad is one task an advertiser can handle in conversation with Claude. The campaign can be aimed at Walmart Audiences, at lists of B2B (business-to-business) companies, at lookalikes, at website visitors, or at the advertiser's own lists from a CRM, a customer relationship management system. All five targeting choices come through Vibe.co, a self-serve streaming TV platform listed on the Claude marketplace.